An account executive who sells payroll software asks Claude whether a prospect suits his product. Answering requires knowing what his own firm sells and to whom.

Common Room's account-research skill, from the partner-built Common Room plugin, calls this "company context": what the user's company sells and who it sells to (its ICP). The skill tells Claude to load it only when a step uses it, meaning fit, ICP or positioning, and not for plain lookups. His fit question qualifies, while asking who owns an account would not.

The first place to look is `Me.company`, which gives the company's name, domains and a summary. If that is empty, Claude looks the company up as an Organization and then searches the web. If neither helps, Claude asks him directly, and only once per session.